**I've heard that with Tinyphone, Claude checks with you before doing anything drastic like erasing a phone. Is that right?**

Yes, according to the Tinyphone plugin's listing in the Claude marketplace. The listing says Claude asks you first before it deletes, erases, restarts or updates a phone through Tinyphone. It also asks before removing a passcode, before turning on Lost Mode, and before inviting someone. If you tell Claude to erase a managed iPhone, for example, the listing says Claude asks you before it does so. Tinyphone is the plugin that keeps only your chosen apps on a kid's or a parent's iPhone.